**Design note: bounding an agent that nobody starts**

A person starts every earlier stage of the AI-native SDLC playbook from Claude Academy. In Stage 6: Maintain, Claude runs headless and autonomously to close the loop, so the design places limits around it.

*A gate between stages.* An independent confidence gate judges each stage's output. It is a deterministic check or an adversarial reviewing agent, and it either lets the output continue or escalates it to a human.

*No model in detection.* A version-controlled, unit-tested script decides when a control band, the range around a metric's normal level, has been breached. It typically computes the mean and standard deviation (σ) over a rolling window and adds Western Electric or similar rules to catch slow drift alongside spikes. Detection is entirely deterministic, and the script invokes Claude once a breach occurs.

*Foundations first.* The loop depends on intent.md as the structured output that restarts it, on Claude-accelerated PR reviews, on hooks as an action boundary, and on a CI/CD rollback path. The highest autonomy tier invokes that rollback path.

The playbook's insurance example shows the limits at work. A release at 13:52 cuts a claim status panel's cache from 60 seconds to zero. All page views then hit claims-core, a backend that allows 50 requests a second, and at 14:00 the endpoint's 5xx rate breaches 3σ. The Claude agent is held to two listed routes, a pull request or the rollback-deploy runbook. Since a release preceded the breach by minutes, the agent runs the runbook, which had been approved beforehand, and then writes what it found as intent.md.